**Q: The Step 3 kickoff prompt in the Claude Code Migration Kit looks thin for a job this big. I assume I should expand it with all my translation conventions before running it?**

A: No. The kit says that `prompts/04-translation-kickoff.md` is deliberately short. Its reasoning is that by Step 3, the translation step, "the rulebook is the prompt." Every agent in that step reads the migration's rulebook, `RULEBOOK.md`, and an amended rulebook is one of the prompt's prerequisites. The kit treats a growing kickoff as a symptom of unfinished earlier work: "if your kickoff needs to be longer than this, your rulebook isn't done." An urge to add conventions to the kickoff therefore points to gaps in the rulebook.